The read-only copy of a moved project in standalone Claude Design still allows two things until the site closes on December 14, 2026. People can read its chats and comments, by opening it from the standalone home page, because a link to the project usually opens the artifact in Claude. They can also download a .zip with every file, including any that didn't move. Nobody can edit the copy, chat with Claude in it, upload files, add comments, or duplicate it.